Dictating to Claude on a Mac does not have to cost the Caps Lock key. A user whose other apps conflict with it can assign a custom keyboard shortcut to dictation instead, and a user who has no need for spoken input can disable the trigger altogether. Caps Lock remains the third option. All three choices come from the **Voice shortcut** setting for quick entry in Claude Desktop (dictation needs macOS 14 or later), reached through **Settings > Desktop app**, or **Settings > System** under **This computer** in the older layout.